**Must I fill in limits before a workspace is usable?**

*First week administering Claude Platform. I added a workspace for our support team and skipped the spend and rate limit settings. Will their API calls be blocked until I enter numbers?*

Leaving them blank doesn't block anything. When a workspace has no limits of its own, its limits equal the organization's limits. The support team's workspace is therefore bound by the same ceiling as the organization as a whole: it isn't zero, and it isn't unlimited either.

Set a custom limit only when you want that workspace held lower, for example a monthly spend limit or a smaller requests-per-minute figure. Custom values can tighten a workspace beneath the organization's limits, and they can never loosen it beyond them.